**Getting a document read by Claude when it is stored as a PDF**

Applications that process documents often receive them as PDF files and need a summary or specific information from them. A developer building such an application can hand the file itself to Claude, because Claude reads and analyzes PDFs directly. The file travels in a Claude API request together with a text instruction that says what to do with it. The feature that allows this is the Claude API's PDF support.